Whether Claude can pull the text out of a case document, or search within the contents of documents, depends on which MyCase plan a law firm subscribes to. That plan condition on document text extraction and document content search is one of the limitations listed for 8am MyCase, the Claude marketplace plugin that links Claude with 8am's legal practice management software, MyCase.